**Q: Before I run `/create-docker-mcp-tunnel`, I'd like to know what it's going to do. What's the sequence?**

In Anthropic's mcp-tunnels plugin, `/create-docker-mcp-tunnel` goes through eight steps in order:

1. Preflight checks on your machine.
2. Create the tunnel, which you do in the Claude Console.
3. Generate certificates, namely a CA (certificate authority) and a server certificate.
4. Register the CA, again in the Console.
5. Set up the upstream, the MCP server that the tunnel will expose.
6. Write the proxy config and the Compose file.
7. Start the container stack and verify it.
8. Call the server from Claude.

The command guides you through the two Console steps and runs the rest itself.